**Comparison: three small behaviors, two translations**

Rows 11 to 13 of the run1-toml difference report, kept in Anthropic's code-migration-kit-with-claude-code, compare how two TypeScript ports of toml 0.10.2's `encoder.py` treat unusual input. Translation A was derived from the kit's rulebook, and Translation B was a scratch baseline. "Rulebook right" means A's answer won, and "native right" means B's did.

| Behavior | Translation A | Translation B | Verdict |
|---|---|---|---|
| `isTable` (row 11) | Any object that is not an array, null, tz class or `CommentValue` is a table | Prototype check | native right |
| `null` in an inline table (row 12) | Emits `k = "null"` | `dumpInlineTable` silently drops null/undefined entries | rulebook right |
| `dump()` guard (row 13) | `if (!f.write)` | `typeof sink?.write !== 'function'` | rulebook right, narrowly |

B's check, `proto === Object.prototype || null`, was judged the faithful translation of `isinstance(x, dict)`: class instances become stringified leaf values, as in Python. A recursed into arbitrary class instances as tables. The report traced this to inventory rows that said "plain-object guard" but specified an exclusion list ("not a tz.ts class instance"), which is not a plain-object test. The defect is unreachable in decoder-produced data and wrong for user-supplied data (Amendment 6).

For null entries Python emits `k = "None"`, so A kept the entry with different text. B lost data although its documentation claimed to mirror Python, which skips None only in the scalar branch of `dump_sections`. The report recommended accepting the `"null"` versus `"None"` divergence that both ports share (Amendment 7).

A also kept the message "You can only dump an object to a file descriptor", which B rewrote. Messages count as observable parity surface, and B's guard rejects a truthy non-callable `write` that Python accepts. Amendment 8 asks to codify A's improvised exception mapping.